A vault, in Claude Managed Agents, is where credentials for MCP servers are kept. It exists separately from the agent: the agent's `MCPServers` entries give only a `Name` and a `URL`, with no auth. A vault comes into play when a session is created and its ID is listed in `VaultIDs`. With the Anthropic Go SDK (Managed Agents calls sit under `client.Beta`), that looks like this:

```go
session, err := client.Beta.Sessions.New(ctx, anthropic.BetaSessionNewParams{
    Agent:         anthropic.BetaSessionNewParamsAgentUnion{OfString: anthropic.String(agent.ID)},
    EnvironmentID: environment.ID,
    VaultIDs:      []string{vault.ID},
})
```

Because the field is a slice, a session can attach one vault or several, holding credentials for the agent's MCP server URLs.